Claude Models on Google Cloud (Anthropic managed) is a service for calling Claude through your own Google Cloud project. The work is split between the two companies: Anthropic operates the Claude API, and Google Cloud handles access, which means you sign in with your Google credentials. After the project is set up and your account has access, a first reply takes a few lines of Python. Claude Code can point at that same project when three variables are added to its settings file.